**Changing a page made in a direct message or in Claude Code**

If a page came out of a Slack direct message with Claude, commenting on it is not the way to get an edit. The same is true of an artifact someone published from their own Claude Code session and shared as a link in Slack. Change requests for those pages belong in the conversation that produced them. The reason is the scope of comment handling in Claude Tag, which covers pages published from a channel or a channel thread and no others.